**A teammate told me that if Zoom's OAuth token response has an `api_url` value, I have to send every call to that regional address and the normal one won't work. Is that true?**

No, the global address keeps working. The `build-zoom-rest-api-app` skill in the partner-built Zoom plugin for Claude (anthropics/knowledge-work-plugins) notes that you can always use the global URL `https://api.zoom.us` regardless of the `api_url` value.

The `api_url` field in an OAuth token response indicates which region the user belongs to. The skill's advice is to use Zoom's regional base URLs, such as `https://api-eu.zoom.us/v2` for the European Union, for data residency compliance. So the field identifies the user's region, and it does not lock the global URL out.